The `stop_reason` behind an idle Claude Managed Agents session lives on the `session.status_idle` event, not on the session object, which has no such field. The `session.status_idled` webhook does not carry it either, because webhook payloads are thin: an event type plus resource IDs. After that webhook arrives, list the session's events, find the latest `session.status_idle` event and read its `stop_reason`. A value of `budget_reached` means that additional `user.message` events return a 400. The session resumes only when its budget is changed or removed.